**Sentry or Pydantic Logfire for Claude OTel traces: supported?**

Both are. Anthropic counts Sentry and Pydantic Logfire among its partner platforms for OpenTelemetry (OTel) traces from the Claude API and the Anthropic SDK. Sentry is aimed at debugging broken code and misbehaving agents. Pydantic Logfire offers production-grade observability for AI as well as general workloads.

For debugging, pick the tracing type that sees the step you suspect. Client tools executed by the SDK's tool runner appear through SDK tracing, which needs no special permission. Server tools and MCP connector tools, which the API runs, appear through API tracing, which needs Admin permission. Setting up both gives you a request's SDK and API spans in a single trace.